Writing room is the term that the `k12-lesson-plan-creation` skill (anthropics/k12-teacher-skills) uses for the space where students answer, and it should be age-appropriate: the younger the writer, the more room they need. Answers made of composed sentences get lines, with a rule of thumb that K–5 gets ruled lines. Math work space stays open, because computing, drawing and partitioning need a blank surface. A math question that asks for a written explanation gets lines like any other writing task. Answers written in table cells, number lines or graphs need no lines.